If someone must look at a tool's calls before they execute, server-side evaluation will not guarantee it. In Claude Managed Agents, a call that the server judges safe under the `auto` permission policy executes unseen, possibly with results that cannot be undone. The policy that holds calls for a person is `always_ask`, set on the tool in question. Below, the prebuilt toolset defaults to `auto` while `bash` waits for approval and the web tools are off:

```json
{
  "type": "agent_toolset_20260401",
  "default_config": { "permission_policy": { "type": "auto" } },
  "configs": [
    { "name": "bash", "permission_policy": { "type": "always_ask" } },
    { "name": "web_fetch", "enabled": false },
    { "name": "web_search", "enabled": false }
  ]
}
```